**Re-login before each scripted curl call?**

*Habit from other tools: tokens die, so I sign in again before every run. Should my shell script call `ant auth login` at the top before it curls the Claude API?*

Token expiry alone isn't a reason to. `ant auth print-credentials --access-token` handles it: when the active profile's access token is expired, or close to expiring, the command refreshes it first and prints it afterward. Call the command inline, so that it runs for each request:

```bash
-H "Authorization: Bearer $(ant auth print-credentials --access-token)"
```

The refresh happens when the command runs, which is why inline substitution suits a script better than a token you copied earlier. If the script is headed for CI, use Workload Identity Federation there.